To keep rounds fast, a pub-quiz game written in Java quits reading Claude's streamed reply as soon as the answer line has arrived. The host's screen updates quickly, but the step that archives the whole reply now crashes with an exception on this line:

```java
Message message = accumulator.message();
```

The `accumulator` is a `MessageAccumulator`, the Anthropic Java SDK helper that assembles streaming events into a final message. Its `message()` method throws unless the stream was read to its end, so leaving early means it has no result to deliver.

The game has two workable options. It can show the answer line immediately and keep passing the remaining events to `accumulator::accumulate` until the stream finishes, which makes the complete `Message` available for the archive. Or, in rounds where it really does abandon the stream, it skips the call to `accumulator.message()` and archives nothing from the accumulator.